A telecom engineer already issues certificates from an in-house system and wants it to cover the proxy that links network-status tools to Claude Enterprise. For an MCP tunnel on Docker Compose, the "your own server certificate" option works this way:

1. Create a self-signed root certificate authority (CA) dedicated to the tunnel, saved as `ca.crt`.
2. Issue `tls.crt` and `tls.key` directly from it, naming the wildcard `*.<your-tunnel-domain>` or each route's hostname, such as `docs.abc123.tunnel.anthropic.com`.
3. Add the CA to the tunnel with an Owner.
4. Check the server certificate, continuing only if it passes.
5. Delete the `setup` service from `docker-compose.yaml`.
6. Copy the files from the deployment directory:

```bash
sudo install -m 0600 -o 65532 -g 65532 /path/to/tls.crt /path/to/tls.key data/
```

Both certificates must meet their respective requirements.